The Gmail connector for Claude, found in the Claude marketplace, lists nine tools that deal with labels:

```
create_label
delete_label
list_labels
label_message
label_thread
unlabel_message
unlabel_thread
apply_sensitive_message_label
apply_sensitive_thread_label
```

The first three are named for managing the labels themselves. The remaining six come in pairs, with one tool named for a message and its counterpart named for a thread.